A dairy cooperative's administrator compares Keycloak's settings with the list of checks that agent tokens require and finds three with no matching option. She assumes that she needs a different server for the milk-collection agents.

She doesn't. Keycloak, an open-source authorization server, lacks the `typ`, `agent_id`, and `resource` checks on workload authorization grants, the JWTs that a self-hosted Claude Managed Agents deployment trades for access tokens. It is still the single exception to the rule that a server missing a check must not accept grants. The guide "Set up Keycloak for workload authorization grants" makes up for the gaps.

That guide takes the place of steps 1 to 6 of trusting the deployment, from obtaining the key set through registering a client. Step 7 still applies: she gives the operator the exact issuer URL, token endpoint, scope names, and any client ID, and says whether services on those ports or the MCP server's trust the deployment's network.